The `thread_unsupported_request` error comes with HTTP status `400` and concerns message threads on the Claude API. It is returned when the API blocks a `/v1/messages` request that includes `thread` from an organization under zero data retention, meaning Legacy ZDR or Enterprise Frontier Safeguards (EFS ZDR, in beta). Only some such requests are blocked. To resolve it, leave `thread` out and send the full conversation in the request instead.